**How do I assign a custom role to one person?**

*I've been looking for a way to attach my "Developer" role directly to a single user in Claude Enterprise. Where's that control?*

There isn't one. Custom roles are assigned to groups, not directly to individual members, so the person receives the role by belonging to a group that has it. Their own role must also be set to "Custom."

You can make the assignment from either side:

- **From the role:** go to Organization settings > Roles, click the role, select one or more groups in the groups selector, and click "Save role."
- **From the group:** assign the custom role while creating or editing the group in Organization settings > Groups.